`claude-sonnet-5-6` (Claude Sonnet 5.6, the best combination of speed and intelligence) pairs with ten advisors when it is the executor, the model doing the task, in the Claude API's beta advisor tool. The ten are Mythos 5.2, Fable 5.2, Mythos 5.1, Fable 5.1, Mythos 5, Fable 5, Opus 5.6, Opus 5.5, Opus 5 and Sonnet 5.6 itself. An advisor is the model consulted mid-generation for guidance. Opus 4.8, Opus 4.7 and Sonnet 5.5 are not accepted, and naming one returns `400 invalid_request_error`.